What a Claude Platform user profile stores is limited to two kinds of information. One is whatever the developer sends about the end customer, the person or company that uses Claude through the developer's product. The other is any program status or enforcement status that Anthropic sets. Conversation content is not part of a user profile. The details from the developer are not verified by Anthropic.